**What order do events show up in when a Claude API response is streamed?**

A streamed response from the Claude API moves through six event types in this sequence:

1. MessageStart
2. ContentBlockStart
3. ContentBlockDelta, which repeats
4. ContentBlockStop
5. MessageDelta
6. MessageStop

The message opens first, then a content block opens inside it. ContentBlockDelta events follow one after another, each carrying a chunk of the generated text. When the block is finished, ContentBlockStop closes it. MessageDelta then reports that the message is complete, and MessageStop ends the information about that message.